A curriculum director for a mid-sized school district has been asked to find AI learning material that works for several groups at once: classroom teachers, the instructional coaches who support them, and her own central office staff. She has been bookmarking scattered articles and none of them were written with schools in mind.

Claude Academy has a collection built for this audience, called Claude for K-12. It gathers courses, guides, and classroom workflows for K-12 teachers, coaches, and district teams, and its stated aim is to support the craft behind great teaching. Because all three of her groups are named audiences, she can send everyone to the same place, academy.claude.com/collections/k-12, and suggest that they begin with the items listed under "Start here."